Which of the Claude API's client SDKs is in beta? Seven languages are listed without that label: Ruby, PHP, Java, Go, C#, TypeScript, and Python. An eighth language also has a client SDK for calling the Claude API, but a team that picks it should account for the SDK's beta status. That language is Rust.